**A reset day that stays put**

Whether you begin using Claude early or late in the week, and whatever date your subscription started, your allowance renews on the same day and at the same time every week, in full each cycle. That fixed moment is assigned to your account and is how Claude's weekly limits on paid plans work. It differs from the five-hour limit, whose period begins with your first message.